Consider an agent with a 100,000-token allowance that has consumed 60,000 tokens in its current turn when a server-side compaction takes place. Those 60,000 tokens remain charged to the turn, and the allowance does not go back to 100,000. On the Claude API, a mid-turn compaction performed by the server never acts as a reset for the task budget, the advisory beta feature enabled with `task-budgets-2026-03-13`. A turn here means the work that follows one user message without tool results.